Quick information synthesis, in the context of customer support with Claude, means rapidly retrieving, processing and combining information from vast knowledge bases. Claude can do this quickly, while a human agent might need time to research a question or consult multiple sources. Anthropic's customer support agent guide treats a need for this kind of synthesis as a key indicator for automating portions of support with a large language model such as Claude.